Sole proprietors, single-member LLCs and partners are the three kinds of business owner to whom self-employment (SE) tax applies, according to the assumptions Claude works from when it estimates quarterly taxes with Anthropic's Small Business plugin. Those assumptions are written down in `calculation-assumptions.md`, the reference file that accompanies the plugin's tax-season-organizer skill in the anthropics/knowledge-work-plugins repository.